A founder of a twelve-person furniture company has just been told she needs to hire four people by spring. She already uses Claude and wants to know whether any add-on for it is built around hiring rather than general office work. Metaview is one that fits the description. It is listed in the Claude marketplace on claude.com as a plugin, meaning an extension that can be added to Claude, and it describes itself as "The AI platform for recruiting." That phrase is Metaview's own description of its product. To get it, she opens the listing at https://claude.com/marketplace/plugins/metaview and selects "Add to Claude," a link that opens in a new tab.